An account manager at a church-newsletter writing service asks for a list of congregations that now cover all of their own Claude costs. The developer hunts for a payer parameter to narrow the cost query and finds nothing.

No such parameter exists. The Usage and Cost Analytics API has no field or filter for who paid under Linked billing, the Claude Platform OAuth feature (a Beta Service) that bills requests to a customer's Claude organization. The payer is inferred from two fields on the cost endpoint. `amount` is the service's own cost and is 0 for a request the customer pays for, while `list_amount` is the list price either way.

The developer groups by `user_profile_id` alone, omits `time_bucket_width` and keeps rows where `amount` is 0 and `list_amount` is above 0. Such a row usually means the customer paid for all of it, so the list is an inference.